**The commerce agent blueprint needs Claude Managed Agents, doesn't it?**

*We're already on the Messages API, so I wrote it off as not for us.*

It doesn't require Managed Agents, so take another look. The open-source blueprint in Anthropic's commerce agent guide, which is for building shopping and merchant agents, runs on all three paths for building with Claude: Claude Managed Agents, the Claude Agent SDK and the Messages API.

What changes between the paths is who does the work. On the Messages API you write the agent loop and run your own tools and infrastructure. The Agent SDK provides the loop and tool execution in a process you operate. With Managed Agents, Anthropic hosts the loop, tool execution and runtime.